**Q: "Confident absence" in Claude for Manufacturing. Meaning?**

It is the second failure named in `shared/computed-figures.md`, the shared rule on reporting numbers in Anthropic's Claude for Manufacturing plugin. A confident absence is a claim that a record does not exist, made after a single search, about a record that was in fact there. The file gives two examples: "The sister machine has no bearing history" and "There is no PM plan in the library." It sits beside the first failure the file describes, in which a skill does its work correctly and then writes wrong counts or ratios into the summary from memory.